With one terminal open, an engineer at an elevator-inspection firm starts the deployment of the older version and then stares at a blocked prompt, unable to see what's happening.

A Kubernetes rollback of self-hosted Claude Managed Agents uses two terminals. In the second, from the old archive's top directory, deploy the server chart:

```bash
helm upgrade cma-server kubernetes/server/chart --namespace cma-server -f cma-server-values.yaml --wait
```

While Helm waits, read the migration log in the first terminal, where `$server` holds the server Deployment's name:

```bash
kubectl -n cma-server logs job/$server-migrate
```

One exception applies to deployments that use autoscaling. There, this usual `helm upgrade` doesn't start servers that were stopped, and a separate two-step procedure for autoscaled servers is needed to start them.